Whenever a comic-book publisher tries a different cloud for its lettering-review agents, a developer runs find-and-replace over every agent definition, because each cloud spells model names its own way.

A self-hosted Claude Managed Agents server can do that translation in its own settings, with two tools of different reach.

`inference.model_id_prefix` (`CMA_INFERENCE__MODEL_ID_PREFIX`) is the blanket one. It puts the same text before each model ID and works only with the `bedrock` provider. Its default is `us.anthropic.`, or `anthropic.` when `inference.api` is `messages`.

`inference.model_id_overrides` is the targeted one. It is a map from a model ID to the exact ID that the provider expects, and it works with `bedrock`, `vertex`, and `foundry` only. On `foundry`, the target of each entry is a deployment name. This map has no default and can be set only in the YAML settings file.